Input charges in a long Claude API conversation on Claude Fable 5.2 include more than user messages and text responses. That model keeps earlier turns' thinking by default, so the old thinking travels with the history and is priced as input on each later request that contains it. The output-rate charge is not repeated, because thinking tokens are billed as output only at the moment they are generated.